Telling an organization-wide Plugin setting apart from a group's setting comes down to one nested object in the response of `GET /v1/organizations/plugins/{plugin_id}/installation_settings`, a Plugins API endpoint for Claude Enterprise organizations. A setting that belongs to a single RBAC Group shows `type: "rbac_group"` together with the group's ID in `rbac_group_id`. A setting that covers all members of the organization shows `type: "organization"`. The object carrying this information is the installation setting's `target` field.